# Decision guide: planning a PagerDuty call with the pagerduty-api skill

The pagerduty-api skill belongs to the pagerduty plugin in Anthropic's claude-tag-plugins repository. Its endpoint reference, `references/api.md`, settles several questions that come up before a request is sent.

**If the call will create, update or delete something,** a read-only account token will not work. The reference says such tokens cannot mutate anything.

**If the call uses a user token,** expect results bounded by that person's role, because the token inherits it. A Limited User, for instance, can only see what their teams own.

**If the call uses an OAuth-scoped token,** check which scopes were specified when the token was created. The reference names `incidents.read` and `schedules.read` as examples of scopes.

**If the goal is to record a deploy or a config change,** submit a change event to `POST /v2/change/enqueue` in the Events API v2. The reference gives the body as field names:

```
{"routing_key","payload":{"summary","source","timestamp","custom_details"},"links":[{"href","text"}]}
```

**If the question applies across many endpoints,** open the skill's SKILL.md instead, since `references/api.md` defers those topics to it. SKILL.md is the place for the `From:` header on mutations, for body wrappers of the form `{"id","type":"<x>_reference"}`, and for bracket array params together with curl `-g`. It also covers pagination and offset caps, rate limits, and the error envelope. The reference points to operation 5 in SKILL.md, plus its Pagination, Rate limits and Error handling sections.